# Decision guide: what happens to the goal in a math-proof siege run

The siege skill of the math-proof plugin for Claude Code works on one mathematics problem in rounds. A judge writes questions, workers answer them, and the judge keeps a ledger of claims. One ledger claim is the goal, first set in round 1. MIN_ROUNDS, ESC_ROUND and WAVE_DEEP are settings of the skill, and DIR is the run directory.

**If a worker's answer holds a complete written proof or disproof of the goal,** two further workers check that exact text line by line.

**If both checks pass,** the judge has two options: conclude, or raise the goal.

**If round MIN_ROUNDS has not yet been reached,** a doubly checked proof or disproof is the only route to concluding.

**If the judge wants a different target,** it may set a new goal in a later round. In particular, once the goal is proved, the judge may raise it to a more significant statement.

**If the goal is raised,** the proved goal remains in the ledger as the fallback result. The orchestrating Claude session tells the user and copies the proved result to `DIR/result-so-far.md`.

**If two waves of questions bring the raised goal no nearer,** the judge returns to the fallback result.

**If round ESC_ROUND has arrived and no complete proof or disproof is in hand,** that round and later ones may each hold up to WAVE_DEEP questions for higher-effort workers. All but at most two of these are directed at the single statement still missing from the proof.